Tomás, an operating partner who advises portfolio companies, has a spreadsheet of customer revenue for one business and only a name for another. He wants Claude to examine both and is unsure what he must type to get started.

In the private-equity plugin of Anthropic's `anthropics/financial-services` repository, the `unit-economics` slash command accepts either kind of input. Its argument hint, the text that shows what to supply after the command, is:

```
argument-hint: "[company name or path to data]"
```

For the first business Tomás gives the path to his spreadsheet, and for the second he gives the company's name. The command tells Claude: "If a company or file is provided, use it." He can also run it with no argument. In that case the command directs Claude to ask him for the target and for the data he has available.